**Sorting a rejected regex by its contents**

When the Claude API refuses a strict tool's regular expression, the construct inside it determines the message and the remedy. Backreferences, word boundaries and large `{n,m}` ranges are examples of things strict mode cannot compile; they call for a simpler expression and yield `Unsupported regex feature in pattern field: ...`. Lookaheads and lookbehinds have to be taken out and syntax mistakes repaired; these yield `Invalid regex in pattern field: ...`. The dots mark text that differs per case, and both messages refer to the tool's `pattern`.